Only the grading assistant should reach the Claude API, out of all the apps that an online school hosts on Azure. Its developer is filling in the access conditions and is unsure which GUID goes where. She nearly types `api://<APP_ID>` as the audience, since that is the string in her token request.

The conditions live in a federation rule, part of Workload Identity Federation. For a managed identity, `match.claims` holds `oid` (the identity's object ID) and `tid` (the Microsoft Entra tenant ID). For v2.0 tokens, `match.audience` is the client ID of the audience app registration, the `<APP_ID>` GUID:

```json
"match": {
  "audience": "<APP_ID>",
  "claims": {
    "oid": "9f8e7d6c-1a2b-3c4d-5e6f-...",
    "tid": "<TENANT_ID>"
  }
}
```

She should decode a real token and copy its `aud` value exactly, because the rule's audience must equal it.